**How do I send Bedrock traffic through a VPC endpoint or proxy?**

*Claude Desktop on 3P with Amazon Bedrock. We want requests to go to our own endpoint. Which key, and what format?*

Set `inferenceBedrockBaseUrl`, shown as **Bedrock base URL** in the in-app configuration window. It is a string key, available since Claude Desktop 1.2581.0, meant for VPC endpoints and gateway proxies. Write `https://` followed by the host, and append a path if the endpoint needs one:

```xml
<key>inferenceBedrockBaseUrl</key>
<string>https://bedrock-proxy.example.corp</string>
```

Amazon's Bedrock Mantle hosts need the `/anthropic` path after the host.

If a bootstrap server delivers this value, extra rules apply: the URL is origin-pinned to `bootstrapUrl`, and user consent can be required. Values from an MDM profile, the local configuration file or the Enterprise Admin Console avoid both.